# Troubleshooting: Claude Sonnet 4.6 is missing from the Claude Code model list

**Symptom.** The model menu in Claude Code no longer offers Claude Sonnet 4.6, or a session that you began on Sonnet 4.6 has not moved to another model.

**Cause.** Anthropic removed Sonnet 4.6 from the Claude Code model list on the Pro, Max, and Ultra plans. It stopped being selectable there as of December 17, 2026. On those three plans the missing entry is expected and is not a fault in your setup.

**Check your plan.** Team and Enterprise plans were left out of this change, and Sonnet 4.6 is still available on them, Claude Code included. If you use Claude Code on a Team or Enterprise plan, the December 2026 removal does not explain a missing entry.

**Fix for Pro, Max, and Ultra.** Sessions started on Sonnet 4.6 may not have switched models automatically, so make the switch yourself. Claude Sonnet 5.5 is the recommended replacement. In the session, type:

```
/model
```

The `/model` command opens a menu of models. Choose Sonnet 5.5 from it.

**What to expect afterward.** A model change in Claude Code takes effect immediately. The command works during a session, so you can keep working in the session that you already have open. If you have several sessions that began on Sonnet 4.6, run `/model` in each of them, because any one of them may not have switched.